**Q: My Go service builds Claude Managed Agents sessions for a self-hosted environment. I have ten memory stores, one per product team. Can I hand all ten to one session, and where do they go in the create call?**

Ten is too many, because a session accepts up to 8 memory stores. Pick the eight that the session needs.

Attaching them works the same way on a self-hosted environment as on a cloud environment. You list the stores when you create the session. The field is named `resources`, and the Go and C# SDKs spell it `Resources`, so that is the one your Go code sets. Memory stores in self-hosted sandboxes are in beta on the Claude API under the header `managed-agents-2026-04-01`.